**Q: Am I right that a revenue value of `0.0` from a data provider might just mean "no figure available" rather than "earns nothing"?**

Yes, and Anthropic's Small Business plugin instructs its skills to think that way. Its "Absent is not zero" file says zero and absent are different facts and that most APIs conflate them. Faced with a revenue of `0.0`, an empty date or a `null` count, the skill should decide which reading is plausible. The file offers a comparison: a company with no revenue is rare, while a data provider with no figure is common. When zero is implausible, the skill should read the value as unknown and report it as unknown.